**Am I right that Claude Frontier Academy begins with Anthropic's enterprise customers and partners, and that it's meant to broaden later?**

That's correct. Claude Frontier Academy, the Anthropic program to which organizations nominate their strongest people for hands-on training with Claude, starts with enterprise customers and partners. Anthropic says it will grow to serve more roles over time. The first program, the Frontier Deployed Engineer Residency, is for hands-on software engineers and is in early access with a select group of those customers and partners. Anthropic has said additional programs are to be announced in 2027.